Owen has just become an administrator of a university lab's Anthropic organization. He would like to remove an access role that nobody seems to use, but he doesn't know whether administrators are allowed to touch it.

He can check with the Anthropic Terraform provider, which is in public beta. Its `anthropic_beta_rbac_role` data source reads one RBAC (role-based access control) Role by ID, and the nested attributes under `source` describe who controls it. `source.built_in` marks an RBAC Role that Anthropic provisions; the organization's administrators cannot change or delete it. `source.custom` marks an RBAC Role that the organization's administrators can change and delete.

```hcl
data "anthropic_beta_rbac_role" "unused" {
  rbac_role_id = var.role_id
}

output "role_source" {
  value = data.anthropic_beta_rbac_role.unused.source
}
```

A `built_in` role stays as it is. Owen should look for `custom` specifically, because more values of `type` may be added and not being `built_in` doesn't make a role `custom`.